**Headless Claude Code with nobody to answer prompts**

On an unattended headless host, no person is present to respond when Claude Code asks for permission. Version 2.1.259, released on September 2, 2026, offered a way to turn each would-be prompt into an automatic denial, while whichever permission mode was active, auto mode included, went on making decisions. The option for this is `--permission-prompts none`.